The `sesrsc_` prefix marks the ID of a session resource in Managed Agents. When the Anthropic Java SDK's beta call `client.beta().sessions().resources().add(...)` attaches a file to a session, it hands back a resource object, and `resource.id()` on that object gives a value such as `"sesrsc_01ABC..."`. This ID is the resource's own, separate from the file ID that was passed in.

```java
var resource = client.beta().sessions().resources().add(session.id(), ResourceAddParams.builder()
    .betaManagedAgentsFileResourceParams(BetaManagedAgentsFileResourceParams.builder()
        .fileId(file.id())
        .build())
    .build());
System.out.println(resource.id()); // "sesrsc_01ABC..."
```